Following a merger, a veterinary-clinic software team shuffles its GitHub setup: one repository gets a new name, another moves to a sister organization, and an organization is renamed. Its config file for Claude's Slack access still has the old names.

The Claude Tag API (beta, Claude Enterprise organizations only) refuses former names in a Bundle's repository lists, and the error from Update Bundle Repositories reflects what changed. A renamed repository gives `400` with `repository_renamed`. A repository transferred to another connected GitHub organization can give that same error. A renamed organization's old `owner/*` entry gives `repository_not_available`. The refusal has exceptions when something else has taken the old name, and an accepted former name can grant Claude access to a different repository. The team should refresh the file from a current read before sending it.